**Q: Need Claude Fable 5.1 to stop regenerating entire files for small edits. What do I write, and where does it go?**

Append this instruction to either the system prompt or the first user message:

```text
The number of tokens used to edit files is best minimized, all else being equal. Therefore, when it will not affect the end result, try to surgically edit a file rather than rewrite the entire thing.
```

Without it, Claude Fable 5.1 rewrites whole text files more often than Claude Fable 5, which costs extra output tokens and time unless the file is short or mostly changing. Once the instruction is in place, Claude Fable 5.1 acts like Claude Fable 5 on small and medium changes.